Spring-cleaning the configuration of a ferry-timetable chatbot, a developer comes across the string `context-management-2025-06-27`. It has a date in it and no comment, so it looks like a leftover that could be deleted.

The string is a beta header for the Claude API. Beta headers give access to experimental features and new model capabilities before those become part of the standard API. A request sends the header in order to use a feature that is still at that stage.

This one is required for context editing, the feature that selectively clears old tool results or earlier thinking blocks from a conversation as it grows. The chatbot relies on it to shed outdated sailing lookups, through `context_management` on `/v1/messages`. Context editing is in beta on every model, so the header has to stay, and the developer adds a comment explaining why.